At version `v6.1.5.43366`, the Unreal wrapper package of the Zoom Meeting SDK lagged the mobile and desktop Meeting SDK package streams that were current in one workspace snapshot. The comparison holds for that snapshot, which is the condition attached to it. It was recorded as a drift note in `versioning-and-compatibility.md`, the Unreal versioning reference of the Zoom plugin for Claude, a partner-built plugin for planning, building and debugging Zoom integrations.